A finance manager asks Claude Code to export her unknown counterparties from TRES Finance, and the run halts with a message about a missing library before any spreadsheet appears. This is intended behavior in the `tres-export-3rd-party-contacts` skill of the TRES Finance plugin. The skill builds its XLSX workbook in Python using the library `openpyxl`, pinned as `openpyxl==3.1.5`. When the library is absent, the skill tells Claude to stop and show a message saying that openpyxl is not installed and asking the user to run this command:

```
python3 -m venv .venv && .venv/bin/pip install openpyxl==3.1.5
```

The command creates a virtual environment in `.venv` and installs version 3.1.5 into it. The installation is left to the user to run.